**Won't hill-climbing just crown whichever round has the top headline score?**

*I want the pass rate of our Claude app up, but not by a round that makes it pricier. I've assumed I'd have to police that by hand.*

The `goal` field in `_state.json` covers this. In the `/claude-api hillclimb` loop it records three things: the metric or perf field being optimized, its direction, and the metrics the loop must hold. Yours would be:

```json
"goal": {"target": "pass", "direction": "higher", "hold": ["cost_usd"]}
```

The `best` entry is then picked against that goal rather than blindly against the report's headline metric. Since the target can be a perf field, the same mechanism serves loops that aim to bring cost or latency down while quality holds.